**Q: I'm new to this plugin. Does Claude see who the applicants are while it scores them, or is something hidden first?**

Scoring is meant to run on a stripped version of each application. The hiring-screener skill in Anthropic's small-business plugin calls for an anonymization pass first, a step that takes out details that should not influence the read. It removes or sets aside name, contact details, photo, address, graduation dates, school names and any personal detail unrelated to the work. It keeps job titles, employers, tenure lengths, described responsibilities, tools and systems, certifications and stated availability. Identity returns only once the ranking is done. The skill reasons that the fair-screening constraint is easier to hold when the information is not on the page.